**Decision guide: questions a team faces when adopting Claude Fable 5**

Anthropic's webinar "Building on the Claude Platform: Claude Fable 5 and model orchestration patterns" addresses several decisions that arise when a team considers Claude Fable 5. The questions below follow its content.

**Which work should move to Fable 5?** The webinar's answer is to measure. A team builds an eval suite, a set of evaluations drawn from its own tasks, and uses it to decide what moves. The suite is meant to be scoped to those tasks and to survive model upgrades.

**Does Fable 5 have to perform the work itself?** Under the advisor strategy it does not. In this orchestration pattern Fable 5 supplies the strategy and a smaller, cheaper model carries out the work. Anthropic says that the result often matches frontier-level output at a fraction of the token cost.

**What evidence is offered for the pattern?** The session demonstrates how the advisor pattern runs on the Claude Platform and presents eval results covering both intelligence and cost.

**How else can spending be controlled?** Four methods for managing cost are named in the webinar:

1. Effort levels
2. Prompt caching
3. Batch processing
4. Task budgets

**Who on the team should watch it?** Anthropic aims the webinar at developers who build agents and orchestration on the API, at Heads of AI, and at the platform engineering and architecture leaders who own model strategy and internal evals.